**Q: I keep a lookup table with one model ID per cloud provider. What goes in the AWS Bedrock row for Claude Haiku 4.5?**

One row is not enough, because Claude Haiku 4.5 has two Bedrock IDs and the right one depends on how you connect:

| Platform | Model ID |
| :-- | :-- |
| Amazon Bedrock | `anthropic.claude-haiku-4-5` |
| Amazon Bedrock (`bedrock-runtime`) | `global.anthropic.claude-haiku-4-5-20251001-v1:0` |

The second row is for the `bedrock-runtime` endpoint, which serves the InvokeModel and Converse APIs. If your code calls either of those APIs, use the long ID that starts with `global.`. Claude Platform on AWS is listed as yet another platform, with the ID `claude-haiku-4-5`, so key the table by platform instead of by cloud provider.